**What `user.tool_confirmation` covers with Managed Agents async tools**

A `user.tool_confirmation` event allows or denies one tool call. In a Claude Managed Agents session with async tools, its scope is the call's input only. Files, the shell's working directory and shell variables fall outside it, and other calls can alter them during the wait. A Python SDK confirmation, where `call` is the waiting tool use event:

```python
client.beta.sessions.events.send(session.id, events=[
    {"type": "user.tool_confirmation", "tool_use_id": call.id, "result": "allow"}
])
```

An allowed call can begin even though an earlier call is still waiting. Before any answer is sent, the agent can also accomplish the same goal by another route.